**Q: What's the filter syntax for MCP event subscriptions? I'd like to pass a JSONPath or CEL expression.**

There is no such syntax. In SEP-3415, the Model Context Protocol (MCP) Events Extension (created 2026-10-05, status Final), a client subscribes with `(name, arguments)`, and the arguments are simple key-value pairs. A rich query language is out of scope for this revision, so the extension offers no CEL, no JSONPath and no complex predicate language.

Each server defines its own argument semantics through the `inputSchema` of the event type. Call `events/list` to see a server's event types, and read the `inputSchema` to learn which arguments you can pass.